An operations manager at a fitness booking platform opens the product dashboard and scrolls three times to reach the end. One tile shows a bare number with nothing beside it, and several charts have gone untouched since spring.

Each of these is an anti-pattern according to the metrics-review skill in Anthropic's product-management plugin, published in the anthropics/knowledge-work-plugins repository on GitHub. A dashboard that requires scrolling has too many metrics, and the skill's rule is direct: "If it does not fit on one screen, cut metrics." A current value displayed with no previous period or target is the "no comparison" problem, since the raw number has no context. Metrics that have not been updated or reviewed in months make a stale dashboard. The skill's design principles suggest focusing on 5-10 metrics that matter and moving everything else into a detailed report.